Marcus, an operations analyst at an architecture firm, is cleaning up how the firm labels its Claude projects. He wants to see every label category the organization has defined, starting with the most recent additions. He also has the ID of an old category and suspects it was archived.

These categories are project tag keys, and the Claude API's beta Organization endpoints offer two ways to read them. The first lists the organization's tag keys, newest first:

```
GET /v1/organizations/apps/project_tag_keys
```

The second retrieves a single key by its ID:

```
GET /v1/organizations/apps/project_tag_keys/{project_tag_key_id}
```

That lookup returns the tag key whether it is archived or not, so Marcus can put the old ID in place of `project_tag_key_id` and fetch it without first knowing its status.